**Server-side compaction: choosing the limit**

Server-side compaction, a Claude API beta feature (header `compact-2026-09-04`) that replaces older messages with a summary, is triggered by a limit that the developer chooses. When the sum of `input_tokens` and `output_tokens` from a response's `usage` field passes that limit, the developer asks for a summary. The limit belongs well below the context window, because Claude has to read the whole conversation in order to summarize it. Waiting until the API returns an error saying the conversation is too big is too late.